**Recipe: a shell setup step that handles both success and failure with `ant`**

*Result:* a script that checks that the Claude API answers, creates an agent (a beta resource) through the Anthropic CLI, and keeps the new ID.

*Step 1: smoke-test with a non-beta call.* Messages need no `beta:` prefix, and neither does `ant models list`.

```sh
ant messages create --model claude-opus-5-6 --max-tokens 1024 \
  --message '{role: user, content: "Hello"}' --format-error json
```

`--format-error` does for error responses what `--format` does for normal ones, so a failed call here is rendered as JSON.

*Step 2: create the agent and keep one value.*

```sh
AGENT_ID=$(ant beta:agents create --name "My Agent" --model '{id: claude-sonnet-5-6}' \
  --transform id -r)
```

Two flags cooperate. `--transform` evaluates a GJSON path, a short expression that selects fields, against the response. `-r` (long form `--raw-output`) then prints a string result bare, in the manner of jq, so the variable holds the ID with no quote marks around it.

*Step 3: trim the error too.* Error responses are handled by a separate flag, `--transform-error`. Look at the JSON error once, choose the GJSON path of the field you want, and store it in `ERR_PATH`:

```sh
ant beta:agents retrieve --agent-id "$AGENT_ID" \
  --format json --transform-error "$ERR_PATH" -r
```

*Version condition.* `-r` unquotes a string picked by `--transform-error` only on `ant` 2.7.0 or later. Confirm the version on the machine that runs the script before depending on a bare error string.